**Q: With Insight Timer in Claude, can I just describe what I need, like settling my nerves before a meeting, without naming a specific track?**

Yes, that is how the Insight Timer listing in the Claude marketplace presents it. The listing gives three example needs: winding down before bed, calming pre-meeting nerves, and finding a Yoga Nidra session for tonight. For requests like these, it says, "Just ask and Claude will surface the right tracks, teachers, or talks." Two of those three examples describe a situation without naming any content at all, so a track title isn't required. What comes back may be a track, a teacher, or a talk.